Claude Duet, Anthropic's proactive agent app, was released with a new dedicated classifier and a safety system prompt. Together they check each message and guard against leaks of sensitive information. Anthropic's reasoning is that an agent that reads email and sends messages for a user is constantly deciding where information should go.